Ben's Rust desktop utility has a client and a prepared request for Claude, and now he is stuck on two things: which call actually sends it, and how to get plain words out of the reply for a text box.

With the Anthropic SDK for Rust, the `anthropic` crate in public beta, each takes one line:

```rust
let client = Client::from_env()?;
let params = MessageCreateParams::new(
    Model::ClaudeOpus5_6,
    [MessageParam::user("Hello, Claude")],
    1024,
);
let message = client.messages().create(params).await?;
println!("{}", message.text());
```

`client.messages().create(params).await?` sends the request to the Claude API and returns a message. The call is asynchronous, so it belongs in an async function, and the default HTTP client needs a tokio runtime. Calling `message.text()` on the result gives the text of the response, which Ben can put in his text box instead of printing it.